**When to stop reading a Managed Agents stream in Rust**

Going idle is not enough reason to leave the event loop of a Claude Managed Agents session (beta). With a stop reason of `"requires_action"`, the client stays in the loop. Every other stop reason is a cue to exit, and termination is one without any condition. In the Rust SDK, the test is `idle.stop_reason.kind()` on `SessionStatusIdle`, and the unconditional exit is `SessionStatusTerminated`.

```rust
use anthropic::types::beta::sessions::events::BetaManagedAgentsStreamSessionEvents as Event;

while let Some(event) = stream.try_next().await? {
    match event {
        Event::SessionStatusIdle(idle) if idle.stop_reason.kind() != "requires_action" => break,
        Event::SessionStatusTerminated(_) => break,
        _ => {}
    }
}
```